**Raising the logger's level wasn't enough either**

A parking-permit chatbot logs through pino. Chasing a flaky Claude call, the on-call developer lowers pino's threshold to its most talkative setting and still sees no request activity from the SDK. A colleague had earlier tried changing only the client and got the same silence.

Each of them opened one of two gates. In the Anthropic TypeScript SDK, the `logLevel` option (default `'warn'`) decides which messages reach a custom logger, and the logger's own level can then hide more. Pino defaults to `"info"`, which hides debug messages. Both must be set to debug:

```typescript
import pino from "pino";

const client = new Anthropic({
  logger: pino({ level: "debug" }).child({ name: "Anthropic" }),
  logLevel: "debug"
});
```

Debug lines now arrive, but pino prints the message text alone, without headers or bodies. The SDK's default logger, `globalThis.console`, does print those, though Node.js and Bun shorten nested values.